Some teams want an agent in production but have no need to operate the agent loop on their own infrastructure. For them, hosting the Claude Agent SDK is not the only option. Anthropic can host the loop, leaving the application to submit events and read back results as a stream, using either the REST API or the client SDKs. The product that works this way is called Managed Agents.